Whether a problem was supplied as a file or typed inline is decided from the text remaining after settings. A one-line remainder naming an existing file is used as the problem file, even with spaces in the path: outer whitespace and one pair of quotes are dropped, backslash-escaped spaces count as spaces, and Read or Glob, never the shell, confirms the file. When no such file exists and the text could be more than a path, all of it, with its line breaks, is taken verbatim as the problem. `/math-proof:siege` in Claude Code's math-proof plugin works this way.